**Q: My Claude Managed Agents environment has limited networking, so the agent's web search and page fetching are locked down too, right?**

No. Environment networking does not apply to `web_search` or `web_fetch`, which run on Anthropic's servers outside the sandbox, and the Console's org-level web settings do not apply either. You restrict each tool on its own `configs` entry in the agent toolset, using either `allowed_domains` or `blocked_domains`, one or the other. A list holds 1–64 plain hostnames, subdomains are covered, and each tool has its own list.

The two tools react differently. A blocked `web_fetch` returns the error result `url_not_allowed`, while `web_search` omits disallowed results. Those same entries also take `max_content_tokens` for `web_fetch` and `user_location` for `web_search`.